Clients of an MCP server can be told when its tools or resources change, though such messages should be rare and sent only when the server's capabilities genuinely change. A change to the tools list is signaled with the method `notifications/tools/list_changed`, and a change to resources with `notifications/resources/list_changed`. Anthropic's mcp-builder skill, in its Node/TypeScript guide for existing projects on TypeScript SDK v1, sends either method through `server.notification()`.

```typescript
server.notification({
  method: "notifications/resources/list_changed"
});
```